Claude Enterprise Analytics API history begins on January 1, 2026. The API gives Claude Enterprise organizations programmatic access to engagement, adoption, and cost data across products such as chat, projects, and Claude Code, and that data is available only for dates on or after that day. A backfill job that walks through past days should use January 1, 2026 as its lower bound.